A weather widget for cyclists calls a flaky forecast service through a Claude tool. The developer wants to spot failed lookups and trim bulky responses before Claude sees them, and has started writing the request-and-execute loop by hand to get that access.

Neither need calls for a manual loop. The Claude API's SDK tool runner (beta) already covers both:

- **Error interception:** inspect the tool result before it returns to Claude with `generate_tool_call_response()` or `generateToolResponse()`, depending on the SDK, then stop early or handle the failure yourself.
- **Result modification:** mutate the result before it goes back, for example to transform the output or to add `cache_control` for prompt caching.

These hooks are SDK helper features, not API parameters. The widget can stay on the runner, and a manual loop remains the recommendation for human approval, custom logging or conditional execution.